A maritime lawyer reads the list of practice types during setup and finds that none describes her work. She'd rather not pick the nearest one and inherit wrong assumptions.

The cold-start-interview skill of the ai-governance-legal plugin, in Anthropic's claude-for-legal repository, anticipates this for maritime work, international arbitration, public international law, amicus-only practice, academic consulting, pro bono panels, tribal court, military justice and anything else the standard categories assume away. Claude is told to invite her to describe the practice in her own words: what she does, who for, which jurisdictions and forums, and what the work looks like. It builds the practice profile from that description and flags which template fields were filled, adapted, or left empty because they don't apply. The skill's reasoning: "A profile built from a forced fit is worse than a sparse profile built from what's actually true."